An engineer setting up a bike-share support bot wants to test AWS credentials and Claude access from a bare build machine that has no SDK installed. A plain cURL request to Amazon Bedrock's `bedrock-runtime` endpoint does the job. This one uses a global endpoint, which routes requests to regions with available capacity:

```bash
curl https://bedrock-runtime.us-west-2.amazonaws.com/model/global.anthropic.claude-opus-5-6/invoke \
  --aws-sigv4 "aws:amz:us-west-2:bedrock" \
  -u "$AWS_ACCESS_KEY_ID:$AWS_SECRET_ACCESS_KEY" \
  -H "x-amz-security-token: $AWS_SESSION_TOKEN" \
  -H "content-type: application/json" \
  -d '{
    "anthropic_version": "bedrock-2023-05-31",
    "max_tokens": 1024,
    "messages": [{"role": "user", "content": "Hello, world"}]
  }'
```

The model ID, `global.anthropic.claude-opus-5-6`, belongs in the URL path between `/model/` and `/invoke`. The JSON body carries `anthropic_version` set to `bedrock-2023-05-31`, along with `max_tokens` and `messages`. Authentication combines the `--aws-sigv4` option, the access key pair passed with `-u`, and the session token in the `x-amz-security-token` header. All three credential variables need to be set before the command runs.